# How to turn off local Code sessions in Claude Desktop

Claude Desktop can run a Code session on the user's device or on a remote host over SSH. These steps turn off the sessions on the device while leaving users a working remote option.

1. **Check the allowed hosts.** Confirm that the `sshHostAllowlist` that applies on the device allows the hosts people need. If SSH remote sessions are also off, users can start neither a local session nor an SSH one.

2. **Order the pre-configured connections.** This step applies if you supply connections through `sshConfigs`. Claude Desktop selects the first entry for any user who hasn't selected a connection or added one in the app, so make it an allowed host that all of these users can use. Entries from Claude Code come before entries in your Claude Desktop configuration, which affects which one is first.

3. **Set `disableDesktopLocalSessions` to `true`.** The place follows from how devices get their configuration:
   - With device management, put it alongside your other Claude Desktop settings.
   - With a bootstrap server or the Enterprise Admin Console, put it in the server's response or in the console. That configuration replaces the device-management value, even where it omits the key.
   - Where users applied the configuration locally, add Claude Code's key of the same name to Claude Code's managed settings. New Claude Code managed settings can replace Claude Desktop's policy, including the sandbox.

The key can end up in both Claude Desktop's configuration and Claude Code's managed settings. In that case `true` in either one turns local Code sessions off, so turning them back on means that neither place can hold `true`.